Claude for Foundation Models, the beta Swift package that plugs Claude into Apple's Foundation Models framework, carries out the whole App Attest handshake once you choose `.appAttest`. On the app's first use of Claude on a physical device, it asks Anthropic for a challenge, attests the device with Apple's `DCAppAttestService`, and trades the verified attestation for an access token. It also requests new tokens as earlier ones expire. Your code supplies the client ID and contains no attestation or refresh logic.

```swift
let model = ClaudeLanguageModel(name: .sonnet5, auth: .appAttest(clientID: "clid_..."))
let session = LanguageModelSession(model: model)
```